Every headline that a newsroom's copy desk tool checks is sent to Claude Opus 5.6 together with the full house style guide. The guide is long and identical each time, and the developer would like it reused across requests.

Prompt caching fits this: the system prompt is marked so that later requests can read it from a cache. In the Anthropic PHP SDK, `system:` takes an array of text blocks, and `cacheControl` goes on the last block.

```php
$message = $client->messages->create(
    model: 'claude-opus-5-6',
    maxTokens: 16000,
    system: [
        ['type' => 'text', 'text' => $styleGuide, 'cacheControl' => ['type' => 'ephemeral']],
    ],
    messages: [['role' => 'user', 'content' => $headline]],
);
```

Plain array shapes with camelCase keys, such as `cacheControl`, are the idiomatic way to write this in PHP. The headline, which changes each time, stays in `messages:`.